**On-call runbook: alerts that involve Claude's thinking (Messages API, `claude-opus-5-6`)**

Our contract-summary service calls Claude Opus 5.6 with `thinking={"type": "adaptive"}`. Thinking is reasoning that Claude does before it writes an answer. Use this runbook to separate normal behavior from conditions that need a change.

**Alert: "empty field in response." Close it.** A response shaped like this is healthy:

```json
{
  "content": [
    {"type": "thinking", "thinking": "", "signature": "EosnCkYICxIMMb3LzNrMu..."},
    {"type": "text", "text": "..."}
  ]
}
```

Thinking text is hidden by default, so the block carries a signature and a blank string. The answer is in the `text` block after it.

**Change request: lower `max_tokens` to match summary length. Push back.** Thinking counts toward `max_tokens`. A limit sized to the visible summary leaves no allowance for the reasoning, and the value must cover both.

**Conditions that justify adjusting thinking.** Escalate to the owning team when one of these four applies:

1. Someone needs to see how Claude arrived at an answer.
2. Difficult questions are getting shallow answers.
3. Routine requests are costing more reasoning than they need.
4. Users can't tell what is going on during a long agent task.

**Conditions that don't.** If the product displays only answers, and those answers are good enough at an acceptable cost, leave the default alone. By default Claude thinks when a request calls for it, and the thinking text is omitted from the response.

**Alert: "users want the same summary sooner."** Route this one to fast mode, the feature for having the same response written more quickly.